A solutions architect is assessing whether agents at a kitchen design company could follow along in a customer's browser. The site has a 3D room planner drawn with WebGL, tutorial videos, and a brochure viewer that paints PDF pages onto a canvas.

Those three parts fall under a known limitation of the Zoom Cobrowse SDK, which synchronizes a customer's web page to an agent. The `zoom-cobrowse-sdk` skill in the partner-built Zoom plugin (anthropics/knowledge-work-plugins) lists six kinds of content that are not synchronized: HTML5 Canvas elements, WebGL content, audio and video elements, Shadow DOM, PDFs rendered with Canvas, and Web Components.

The planner, the videos and the brochure viewer all match entries on that list. He also checks whether the site's interface relies on Web Components or Shadow DOM, since the SDK does not synchronize those either.